A help desk lead at a meal-kit company opens Intercom to a long queue. Some messages need sorting, some need replies, a few must go to engineers with the background attached, and the same solved problems keep returning because nobody writes them up.

The customer-support plugin in Anthropic's anthropics/knowledge-work-plugins repository matches each part of that day. It triages tickets, drafts responses, packages escalations, researches customer context and turns resolved issues into knowledge base articles.

Connectors wire Claude to external tools via MCP servers, and this plugin has them for Slack, Intercom, HubSpot, Guru, Jira, Notion and Microsoft 365. He can install it in Claude Cowork from claude.com/plugins; it is also compatible with Claude Code. Anthropic calls these plugins generic starting points, so he can modify the skill instructions to match how his team actually handles escalations.